**I assume the FHIR export in clinical-note-extract sends my records back through a model to build the resources. Is that right?**

No, the export makes no model call. In the clinical-note-extract skill from Anthropic's anthropics/healthcare repository, the FHIR export is a deterministic transform over records that have already been validated. A fixed mapping is enough because the skill labels each finding on three assertion axes, and those axes map directly onto FHIR. The axes are `presence` (present, absent or possible), `temporality` (current, historical or hypothetical) and `experiencer` (whether the finding concerns the patient, a family member or someone else).